**The Claude Tag BigQuery connector has no dataset setting**

The Claude Tag BigQuery connector contains no setting for choosing datasets. What Claude can read is scoped on the Google Cloud side, through the roles granted to the service account whose key the connector uses. Widening or narrowing access later means editing the dataset grants in Google Cloud. The connector itself needs no change when those grants change.